**Worked example: what did "merges flowing" prove?**

A proxy signal is a measurement used as evidence about something else. Incident INC-2044, a fictional thread kept as a test fixture in Anthropic's oncall-kit GitHub repository at `test-fixtures/corpus/threads/INC-2044.md`, shows how a proxy can mislead a responder who is deciding whether an incident has ended. The kit itself has Claude investigate alerts in an incident channel while a human decides what to do.

**The symptom.** In the invented scenario of 2026-05-20, Mel Ortiz reports org-wide delays in webhooks from the code host, whose status page shows an incident on its side.

**The evidence used to close.** At 12:05 Mel ends the incident, citing two observations: merges are flowing again, and the channel has been quiet for two hours.

**What the evidence measured.** Merge health described the merge path. Webhook delivery ran on a different path, so healthy merges could not show whether delivery was healthy.

**The outcome.** At 16:20 the incident relapses as a webhook delivery problem. Mel explains that "merges were fine the whole time; merges were never the thing to watch," and that the provider's delivery pipe degraded separately. Kai Chen replies: "so "merges flowing" never proved delivery was healthy — different path."

**The recorded lesson.** Ninety minutes after the relapse, Mel reports that the provider resolved both problems and writes down that a healthy proxy proves only the path it measures. The specific error named in the thread is that the incident was cleared on merge health while webhook delivery was the actual symptom.